**Q: Running Claude Tag on a self-hosted environment. One long-lived box with a persistent disk OK?**

Avoid that setup. When Claude Tag (Claude in Slack) uses a self-hosted environment, each session should get its own container. In practice:

- Run each runner process in a fresh container or VM that's destroyed when the process exits.
- Set the capacity flag to 1 and keep the default drain grace value:

```
--capacity 1 --drain-grace-sec 0
```

- Don't reuse a filesystem between runner restarts.

A persistent disk breaks the last rule, and a long-lived box breaks the first. Shared containers leave session transcripts and Claude Tag memory behind, and a later session on the same container or disk can read and change them.